**Revaluation (TRES Finance report)**

Revaluation is a TRES Finance report whose API type is spelled `REEVALUATION`. The catalog of the tres-report-advisor skill, part of the TRES Finance plugin for Claude Code, files it under Reconciliation Reports and gives it a single tab, raw_data. Its key columns include Cost Basis ($), Fair Market Value ($), Unrealized Gain/Loss ($), Impairment ($), Impairment Recovery ($) and Accounting Standard, where ($) marks a fiat value.